An administrator may want people to keep browsing outside websites in Claude Desktop's Browser pane while Claude is barred from reading or acting on those pages with its tools. One managed setting does this and leaves Code tab previews of local dev servers alone. In Cowork and chat, the same setting keeps Claude's tools off every page in the built-in browser, even localhost. The key is `browserExternalPageTools`, given the string `"disabled"`:

```json
{ "browserExternalPageTools": "disabled" }
```